`modal.Sandbox` is what tier 2 of the Claude Cookbook recipe "Hosting your agent" uses to run a Python Claude Agent SDK research agent on Modal, a managed serverless host. The Dockerfile is the same one that the Docker tier (tier 1) uses. Running it this way provides a public HTTPS URL, scale-to-zero and no servers to manage. One warning comes with it: because the URL is public, anyone who has it can spend the owner's Anthropic API budget unless access is protected.